**Where a command runs: MCP connections and `/recap` in Claude Code 2.1.284**

Claude Code, Anthropic's agentic coding tool, can be used interactively, where a person types in the terminal, or non-interactively. Three changes in version 2.1.284 depend on how a session or command is reached. Two concern MCP servers, which supply tools to Claude.

**In the interactive terminal**

One command was added for servers that are not ready:

```
/mcp reconnect all
```

It retries, all at once, every MCP server that failed to connect or needs authentication.

**On the first turn of a non-interactive run**

The startup wait variable can be set to zero:

```
CLAUDE_CODE_MCP_STARTUP_WAIT_MS=0
```

Even with that value, the first turn waits up to 2s for MCP servers that are still connecting, provided they are named by `--allowedTools` or by an `mcp_tool` hook.

**For `/recap`, by route of arrival**

| How `/recap` arrives | Result from 2.1.284 |
|---|---|
| Typed in the terminal | It runs as before. |
| Typed in the Claude apps or Remote Control | It runs as before. |
| Through `-p` or an SDK host | It runs as before. |
| Relayed from a chat thread, your own included | It declines with a short notice. |
| From a routine or webhook | It declines with a short notice. |

The dividing line for `/recap` is not interactive use, since `-p` still works. The declined cases are chat thread relays, routines and webhooks.